**`managedSettings` (TypeScript Agent SDK)**

`managedSettings` is a `query()` option of type `Settings`, default `undefined`, through which a host process using the TypeScript Agent SDK supplies policy-tier settings to the session it spawns. Administrators take priority. On a machine with admin-deployed managed settings, Claude Code ignores the host's values unless the admin's highest-priority managed source sets `parentSettingsBehavior: 'merge'`. No merge ever happens while a `policyHelper` is supplying managed settings. Values that do get merged go through a restrictive-only filter.